**Quick one: what is `linked_billing_required` asking me to change?**

It asks you to make a customer the payer. The Claude API sends this 403 in linked billing (Claude Platform OAuth, beta) when Anthropic has limited your organization to billing customers, which means your organization can't pay for requests itself. First check whether the request bills a customer at all. It does so either by setting `bill_to: "user_profile"` in `billing_policy` or by using a customer's access token. A request that sends `billing_policy` needs the beta header `user-profiles-billing-2026-10-01`, and `bill_to: "user_profile"` needs the profile ID in the `anthropic-user-profile-id` header unless you use a customer's access token. Any fallback that resends refused requests with `bill_to: "self"` won't work for an organization under this limit.